**Pinning the MCP tunnel chart by both version and digest**

A version after a colon and a digest after an `@` sign identify the exact chart that a Claude Enterprise MCP tunnel deploys. The pattern is `tunnel:<chart-version>@<chart-digest>`, and both placeholders are replaced with values you recorded or verified earlier. Whether you upgrade a Helm release or render manifests, the pinned reference points at the same location, `oci://us-docker.pkg.dev/anthropic-public-registry/charts/tunnel`. Rendering for an install named `mcp-tunnel` looks like this:

```bash
helm template mcp-tunnel \
  oci://us-docker.pkg.dev/anthropic-public-registry/charts/tunnel:<chart-version>@<chart-digest> \
  -n mcp-tunnel \
  -f values.yaml > rendered.yaml
```